`ANTHROPIC_API_KEY` does nothing for a program that uses the SDK client for Claude Models on Google Cloud (Anthropic managed), the Claude API run by Anthropic and reached through a Google Cloud project. The client ignores that variable, and it ignores `ANTHROPIC_AUTH_TOKEN` as well. The offering doesn't use API keys at all. Setup creates a new Anthropic organization for the project, and the Claude Console doesn't let you create API keys for it. Each request carries a Google OAuth 2.0 access token instead.